**`the rules and hooks in your settings could not be checked for this call, so it is refused`**

Claude Code produces this text when its built-in guard, the check that can refuse a mod or one of its answers or calls, fails partway. A mod (a plugin's hooks module) approved a call, the guard failed while checking that call, and so the guard refused it. The text appears as the reason Claude reads for the denied call.